The per-message form of effort lets a Claude API conversation change its effort level between user turns while keeping the cached prefix, the start of the prompt that prompt caching already holds. Effort is the setting for how many tokens the model spends. The per-message form fits conversations in which some turns are routine and some are hard, because the level can be raised only for the turns that need it. It comes with restrictions and rules on when a change takes effect, which should be checked before use.